Advisor configuration on Claude Managed Agents makes a second model available to the executor, the model working on the task, but it does not guarantee the executor will call it. In Anthropic's Chartography chart-reading runs, Claude Opus 5.5 at `low` effort had a Claude Fable 5.1 advisor configured for three runs and consulted it on 1 task out of 300. Those runs scored 59, 63 and 63, while Opus 5.5 alone scored 70, 68 and 68. Run-to-run spreads on this benchmark were up to 10 points.